The App integrations page in the Claude Console (`platform.claude.com/keys/app-integrations`) lists App Attest app integrations from every workspace in the organization and is where they are revoked. A **Workspace** column shows where each integration belongs, and the **Workspace** filter narrows the list to one workspace. To revoke an integration, open the three-dot **More actions** menu at the end of its row, select **Revoke** and confirm. Revocation is permanent.